Drawing the data flow for a board-game rules assistant, a developer stops at one arrow. When Claude condenses a long chat, does the summary live on the server under some ID he must look up later, or does it come back to him?

It comes back to him. With threshold compaction, a beta Messages API feature enabled by the header `compact-2026-01-12` and a `compact_20260112` edit, the summary is generated server-side, but the results are returned and round-tripped statelessly through the API response. The summary arrives in a `compaction` block, and his Python code sends it along again by appending the response:

```python
messages.append({"role": "assistant", "content": response.content})
```

Threshold compaction is eligible for zero data retention (ZDR). That eligibility has an exception: restrictions apply to Covered Models.